**I'm new to the Common Room plugin and curious: once Claude has my user info, what is it supposed to do with it?**

The plugin's `Me` context guide names three uses for the data in the `Me` object, which represents the logged-in Common Room user. First, Claude scopes queries and respects territory boundaries, filtering results to your own segments unless you ask for a broader view. Second, it personalizes outreach and briefings with your name, title and role. Third, it infers context for reasoning from your Persona in Common Room, such as AE, SDR, CSM or Manager, because the Persona influences how outputs should be framed.